A backend developer named Tomás starts a large refactor on his company's dev box on Friday evening, closes his laptop, and finds on Monday that the work halted partway. The box never rebooted, and he never typed a Claude password there, so the cause puzzles him.

Tomás ran the task in a Claude Desktop SSH session, where Claude Code runs on a remote machine and is controlled from Desktop on his own computer. Because he uses a Claude account, Desktop signed Claude Code in on the dev box for him. That sign-in has a limited life, and when it expires, a task left running waits or stops. A closed laptop alone doesn't have to end a task, but the expiry can. For a job longer than six hours, he should keep Desktop running and connected, with the laptop awake, online and open, so that Desktop can renew the sign-in.